**Q: The v1 bootstrap schema for Claude Desktop still shows `coworkEgressAllowedHosts`. Weren't those keys renamed? Am I stuck with the old names?**

Only on older devices. The flat v1 schema, which describes what a bootstrap server (your configuration endpoint) can return, lists four earlier names: `coworkEgressAllowedHosts`, `coworkSessionRetentionDays`, `coworkVmDiskSizeGB`, and `coworkVmIpv6Enabled`. Claude Desktop 19.28495.0 or later accepts the newer names of these four keys too, even though the v1 schema shows the earlier ones. For a device on a version before 19.28495.0, return the earlier names.

Two other keys were also renamed, both for endpoint detection and response (EDR). You won't find them in the bootstrap schemas.